Background dossiers for a documentary studio are compiled by a research agent on Claude Fable 5.1. The developer heard that Claude Fable 5.2 did well on coding tests and scheduled a swap, expecting better dossiers as a matter of course.

Research results point to a tradeoff. On the 44 DeepResearch Bench II tasks scored for every model, Claude Fable 5.2 cost 20% to 61% less than Fable 5.1 at each effort level (effort is the setting that trades cost for intelligence), but it scored 4.7 to 7.0 points lower. The upgrade was cheaper and weaker on that benchmark. The studio should check Fable 5.2's data retention requirements, run both versions on past dossier briefs at the effort levels it uses, and compare score alongside cost per completed task before switching.